The header `anthropic-beta: ce-plugins-2026-09-01` is accepted by List Plugin Shares, the Claude API endpoint `GET /v1/organizations/plugins/{plugin_id}/shares` in the Plugins API for Claude Enterprise organizations. Sending it is optional. If a request omits this beta header, it must include the `anthropic-version` header, for example:

```
anthropic-version: 2026-10-21
```